**Managed settings: turning auto mode off**

Managed settings let an organization turn Claude Code's auto mode off. Claude Code 2.1.341 (December 9, 2026) improved this so that the change also reached sessions that were already running. The effect on a running session isn't instant: the setting applies soon after that session next enters auto mode.